**After moving up a model, reset the dial**

Hoping to save money, Leila tried a difficult query optimization on the least capable model in Claude Code. She pushed the effort level, the setting for how hard the model works, as high as it goes, and the quality still fell short. She is now switching to a stronger model and plans to leave the setting at max.

She should go back to the default instead, with `/effort auto`. Effort level names are identical on every model, but a given level does not mean the same amount of work on a different model. The more capable model may complete the task with less effort, and she can adjust up or down from the default as needed.

A new model, including a newer version of the one she uses, is also a reason to revisit her regular tasks. A lower effort may give the same results and make them cheaper.